**I went looking for the `form-generation` skill in the Claude for Law School Clinics plugin and it says it's deprecated. What am I supposed to use now?**

Use `/draft`. In the legal-clinic plugin (Claude for Law School Clinics) of Anthropic's GitHub repository anthropics/claude-for-legal, the `form-generation` skill was folded into the draft skill, located at `skills/draft/`, during the plugin's v2 rebuild. Filling in forms, which the plugin calls form population, is now part of what the draft skill does. Run the command followed by the kind of document you need:

```
/draft [document type]
```

Here `[document type]` is a placeholder that you replace with the document you want drafted. The heading of the old skill file gives the same direction: "[DEPRECATED] Form Generation → see `/draft`".